While prototyping a game menu, Darius goes back and forth with Claude Code dozens of times an hour. After many replies, a background security check re-prompts Claude about throwaway code. He still wants a review when Claude commits, so removing everything feels too drastic.

These checks come from Claude Code's security-guidance plugin, and each of its three layers can be turned off by an environment variable while the rest keep running:

| Variable | Layer disabled |
| :- | :- |
| `ENABLE_PATTERN_RULES=0` | Per-edit pattern check, a string match on edited content |
| `ENABLE_STOP_REVIEW=0` | End-of-turn diff review |
| `ENABLE_COMMIT_REVIEW=0` | Commit and push review |

Darius sets `ENABLE_STOP_REVIEW=0`. The follow-ups after each reply stop, while the per-edit check and the commit review continue. The commit layer fires only on commits and pushes that Claude makes through its Bash tool, so commits from his own shell are not reviewed.